Priya runs IT for a design agency, and she suspects a colleague switched a setting that hands out seat levels through the company's single sign-on. She wants to know when it flipped and in which direction, without asking around.

The Compliance API activity feed records this. Calling `GET /v1/compliance/activities` returns compliance activities for the tenant, and the one she needs has the type `org_sso_seat_tier_assignment_toggled`, which means the organization's SSO seat tier assignment was toggled.

```
GET /v1/compliance/activities?activity_types[]=org_sso_seat_tier_assignment_toggled
```

Two fields give her the direction. The boolean `enabled` says whether SSO seat tier assignment is on after the change. The field `previous_enabled` says whether it was on beforehand, but it is optional and can be null, so her script should not assume the earlier value is always there.